Priya manages the website of a family restaurant. An old catering menu, with prices from three years ago, still sits on the site as both a web page and a set of photos. Nobody needs it, and she does not want Claude to repeat those prices when a customer asks it to search the web. She has been reading about technical ways to hide the page.

The simplest option is also the strongest. For a site owner, removing content from the site is the best way to ensure that it will not appear in Claude outputs when Claude searches the web. Removal applies to all content types, so it covers the menu page and the photos alike. Anthropic supports other controls, such as password protection or the noindex robots meta tag, but since Priya has no reason to keep the menu online, she deletes it.